**Questions and Answers: Working Day to Day in Claude Science in Claude**

*What do I install to use Claude Science (beta) in Claude?*
Nothing. Unlike the standalone Claude Science desktop app, which has closed, Claude Science in Claude has no installation step.

*Where does my code run?*
It runs in the cloud by default. Work you do in Claude follows you from one computer to the next.

*Do my existing Claude chats, skills, and connectors still matter?*
Yes. Claude Science works alongside all three.

*Can I monitor a long job away from my desk?*
Start the job on your server or cluster, then check on it from the Claude mobile app.

*How do I look closely at a result?*
On a computer, open it in one of the redesigned viewers, which handle figures, proteins, molecules, and genome tracks. If one region of a figure puzzles you or needs changing, click that part to ask about it or change it.

*How do I show a colleague a result?*
Open the figure, table, or protein structure and select **Share**, which gives you a link to send.

*Does Claude check its work every time?*
Not by default. The Reviewer, the feature that checks Claude's work, runs on demand, which helps you manage your usage. Turn on auto-review when you want it.

*Why is one of these features missing for me?*
On Team and Enterprise, your admin may need to turn on some of them, and some aren't available to every organization.